**The customer has no PIN to share**

One common issue in Zoom Cobrowse support sessions is that the customer can't see the PIN. This matters because, in a flow such as form assistance, the agent enters that PIN to see the customer's form. The troubleshooting step given in the Zoom plugin's co-browsing guide is to look at the event handling and confirm proper attachment of the handler for `pincode_updated`.